**Q: Qualities of the output or steps to follow: which one do I put in a Claude prompt? I assume I have to pick.**

You don't have to choose. Those are the two main approaches to being specific in a prompt for Claude, and professional applications often use them together. The first, quality guidelines, lists the qualities the output should have, such as a length limit or required content. The second, process steps, gives Claude specific steps to follow before it produces the final response. A short story prompt could combine the guideline "keep under 1,000 words" with the step "outline a pivotal scene that reveals the talent". The guideline describes what you want, and the step describes how to get there.